A manufacturing engineer notices that a milling operation booked 12.05 run hours for 100 pieces, while the routing, the planned operation list for the part, gives 7.2 minutes per unit. He wonders whether that closeness is suspicious.

The first test of the backflush check in the Claude for Manufacturing plugin's data-consolidate skill makes this comparison for every operation actuals row. Claude divides actual run hours by quantity completed, then puts that result and the routing's run standard in the same unit. Here the figures are 0.1205 hours and 0.12 hours, about 0.4% apart. Values within 1% of each other mark the row `probable_standard`, meaning that the hours look posted rather than measured.

The common unit is for this comparison only. The dataset keeps each value as its source system wrote it, and rows with different units are flagged with both units named.